**If I click together an agent in the Console UI, will I have to reverse-engineer the request body later? I'd like the definition in my code eventually.**

You won't need to reconstruct it. While you configure an agent in the Claude Console agent builder for Claude Managed Agents (beta), Console displays the equivalent API request for what you have set up. Work through the model, system prompt, MCP servers, tools and skills in the visual interface, adjust them until you are satisfied, and then copy the displayed request into your code. The request is shown as you configure, so the builder also gives you a way to see how the choices you make in the interface are expressed in the API.